**Q: I want the chats in one project, so I planned to send just the project ID to the Claude API's compliance chat list. Will that work?**

Not by itself. On `GET /v1/compliance/apps/chats`, the `project_ids[]` filter requires `user_ids[]` and is not supported for org-wide queries, which are requests that omit `user_ids[]`. Send both together, with at most 10 user IDs per request:

```http
GET /v1/compliance/apps/chats?user_ids[]=USER_ID&project_ids[]=PROJECT_ID
```

Project IDs come from `GET /v1/compliance/apps/projects`. Check `is_coordinated` on the project as well: a project whose `is_coordinated` is true holds no chats, so including its ID adds none to the results.